Disk usage on a video-effects studio's own build machines didn't drop after a developer cleared a wrapped film's Slack channel from Claude. A designer also still had a report that had been published from that channel.

Neither symptom means the request failed. Channel removal in the Claude Tag API, a beta for Claude Enterprise organizations only, can leave some data behind. Files on self-hosted runners can stay, and so can artifacts that a person now owns or that were published before the channel got its current ID.

Other leftovers are possible too: some sessions that were restarted or expired, along with their transcripts; workspace notes that Claude saved from the channel; and the memory and other data of a channel shared across an Enterprise Grid. The Claude Tag documentation covers further options under "Delete data or request deletion."